The actual scoring behind a lost federal bid becomes visible in only one place, and most small businesses pass it up even though it can usually be had on request. That place is the debrief. The recommendation to take it on federal losses comes from `opportunity_sources.md`, a reference file of the grant-rfp-writer skill that Anthropic ships in its Small Business plugin.